**How to investigate a CI pipeline that passes when it should fail, following the On-Call Kit's INC-2031 fixture**

A continuous integration (CI) system can break without raising an alarm. The anthropics/oncall-kit repository on GitHub models this case in `test-fixtures/corpus/threads/INC-2031.md`, one of the made-up incident threads it ships as test fixtures. The file is marked "FICTIONAL — test fixture," so its responders and its outage are invented, but the sequence of steps it shows can be read as a method.

**The symptom.** A change that should have been stopped by unit tests merged with a green status, and no alert went off.

**Establish the scope.** Break failures down by pipeline and set a 6-hour window against the previous day:

```
sum(ci.test.failures) by (pipeline)
```

**Line up recent changes.** Check the releases feed and any merges touching `ci/` paths. The fixture's responder looked back 2 hours.

**Read primary evidence.** Take one complete failure log from the log store and go through it, instead of stopping at its summary.

**Name the cause and the fix.** In INC-2031 the cause was a skip filter, the rule that excludes certain tests from a run, which over-matched after a refactor. The fix was reverting that filter, and the count recovered. The investigator asked the teammate who had first reported the problem to perform the revert.

**Resolve only after recovery shows in the metrics.** The fictional thread closes at the +21 minute mark with the message "metrics back to baseline. resolving."